Building an export for the customer service director, a developer needs the virtual agent's engagements plus the query and variable details that go with them. The Report group of the Zoom Virtual Agent API has three GET operations for this, listed in the Zoom plugin's Virtual Agent reference. ZVA is short for Zoom Virtual Agent.

```
GET /virtual_agent/report/engagements                # GetZVAEngagements
GET /virtual_agent/report/engagements/query_details  # GetZVAQueryDetails
GET /virtual_agent/report/engagements/variables      # GetZVAengagementvariabledetails
```

The first gets ZVA engagements, the second gets ZVA query details, and the third gets ZVA variable details. The third operation ID is spelled `GetZVAengagementvariabledetails`, lowercase after `ZVA`, unlike the other two, and its path ends in `variables`. The developer should copy it exactly when matching operations by ID.